Whether the user or Claude starts it is what separates two parts of a Claude plugin. Typing `/product-management:write-spec` or `/finance:reconciliation` triggers an explicit action, which is a command. Expertise, best practices and step-by-step workflows that Claude pulls in on its own when relevant are skills. The plugins in anthropics/knowledge-work-plugins on GitHub use both.